# Questions about `SDKContextUsage` values (TypeScript Agent SDK)

`SDKContextUsage` is the data form of Claude Code's `/context` report, exported by the TypeScript Agent SDK in v0.3.232 and later.

**Why is `raw_max_tokens` smaller than my model's context window?**
A lower auto-compact window replaces the model's window whenever one applies. You may have set one yourself, and Claude Code also applies a 200K boundary to some models that have a 1M-token window. Whichever window results, `total_tokens` is measured against it.

**Why is a built-in subagent missing from `agents`?**
That array covers custom subagent definitions alone. Each entry has `agent_type`, `tokens`, and a `source` identifier, for instance `plugin`, `userSettings` or `projectSettings`.

**Why is `skills` undefined?**
Claude Code omits the array when no skill contributes tokens. When it is present, it has an entry for each skill in the skill listing, with `name`, `source` and `tokens`, and plugin skills add `plugin_name`.

**How do I group MCP tool tokens by server?**
Use `server_name` on the `mcp_tools` entries. The `name` beside it is the tool's wire name, in the style of `mcp__linear__create_issue`, and `tokens` is that tool's share.

**What does `type` mean on a memory file?**
It labels where the loaded file came from, with values such as `User` or `Project`. The entry's other fields are `path` and `tokens`.

**Is a category row with zero tokens an error?**
No. An `SDKContextUsageCategory`, one row of the usage-by-category breakdown, is allowed to have `tokens` equal to zero.

**Can my code match rows on `name`?**
It should match on `kind`. The `name` field holds the display text that `/context` prints, `Messages` being one example.